**Which failures stop the container and which do not**

A failed GitHub token fetch ends the run with an error, while a failure in CloudWatch metrics leaves the container going. These two outcomes illustrate the try/except pattern with fallbacks that covers most AWS and GitHub operations in Anthropic's Long-Horizon Coding Agent Demo. Its onboarding guide describes this behavior under error handling. The code lives in the riv2025-long-horizon-coding-agent-demo repository, which was made for AWS re:Invent 2025 and has since been archived and left unmaintained.